**Telling apart 403 responses when setting a spend limit**

An HTTP 403 from an attempt to set a spend limit in the Claude API does not by itself say which error occurred, because two method-specific errors share that status. Read `error.details.error_code` in the response body to distinguish them. For the beta Set Spend Limit method (`POST /v1/organizations/spend_limits`), the listed values are `spend_limits_admin_api_writes_not_enabled` and `sandbox_egress_restricted`. Error handling should also allow for the general HTTP errors that any method may return.